When results from a side-by-side model comparison go into a spreadsheet, each row may need an identifier, an object type, a creation value and a model name. Calls to Claude made with the OpenAI SDK can fill all of those columns. The Claude API's compatibility layer for that SDK gives full support to the matching top-level response fields, which are `id`, `object`, `created` and `model`. Some other top-level fields, such as `system_fingerprint`, come back empty.